**How to capture, play and convert raw video with the Zoom Video SDK on Windows**

These steps follow the raw video capture example in the partner-built Zoom plugin of the anthropics/knowledge-work-plugins repository. The frames arrive as YUV420 in the I420 planar layout, which holds a Y (brightness) plane and two chrominance planes, U and V.

**1. Capture the frames.** Subscribe to a user's video with `GetVideoPipe()->subscribe(resolution, delegate)`. Each frame is then delivered to the delegate's `onRawDataFrameReceived()` callback, where you either write the Y, U and V buffers to a file or convert them to RGB. This how-to takes the file route and assumes 720p frames saved as `video.yuv`.

**2. Play the file.** A raw YUV file has no headers, so you must specify the format explicitly:

```cmd
ffplay -video_size 1280x720 -pixel_format yuv420p -f rawvideo video.yuv
```

**3. Convert it to MP4.** FFmpeg needs the same description of the input, plus a frame rate:

```cmd
ffmpeg -video_size 1280x720 -pixel_format yuv420p -framerate 30 -f rawvideo -i video.yuv -c:v libx264 output.mp4
```

**4. Check the flags.** Four flags describe the raw input:

- `-video_size WxH` gives the frame dimensions, and these must match the frames that were captured.
- `-pixel_format yuv420p` selects the I420/YUV420 planar format.
- `-f rawvideo` declares raw video input with no container.
- `-framerate 30` supplies a frame rate, which is an assumed value.

If your capture ran at dimensions other than 1280×720, change `-video_size` in both commands to the real width and height.